Rate Limiting is a security pattern in the advanced reference of the plugin-dev plugin's hook-development skill for Claude Code. The hook keeps the current minute and a count in `/tmp/hook-rate-$$`, and resets the count to 1 when the minute changes. If the stored count within the same minute is greater than 10, it writes a denial to stderr and exits 2.

```bash
rate_file="/tmp/hook-rate-$$"
current_minute=$(date +%Y%m%d%H%M)

if [ -f "$rate_file" ]; then
  last_minute=$(head -1 "$rate_file")
  count=$(tail -1 "$rate_file")

  if [ "$current_minute" = "$last_minute" ]; then
    if [ "$count" -gt 10 ]; then
      echo '{"decision": "deny", "reason": "Rate limit exceeded"}' >&2
      exit 2
    fi
    count=$((count + 1))
  else
    count=1
  fi
else
  count=1
fi

echo "$current_minute" > "$rate_file"
echo "$count" >> "$rate_file"

exit 0
```